**I'm new to the Anthropic Python SDK and just wrote my first function with `@beta_tool`. When something goes wrong inside it, how am I supposed to tell Claude that the call failed?**

Raise a `ToolError`, the SDK's exception for reporting a tool's error back to the model. It is imported from `anthropic.lib.tools`, while the `beta_tool` decorator, which turns a Python function into a tool, comes from `anthropic` itself:

```py
from anthropic import beta_tool
from anthropic.lib.tools import ToolError
```

You can give `ToolError` a string message or a list of content blocks, such as text plus an image. The SDK treats it as an intentional error response, so it isn't logged. A plain exception also reaches the model, but as the text of its `repr()`, and that one does get logged.